**Q: I'm new to Claude skills. I found a folder called docx in Anthropic's anthropics/skills repo on GitHub. What jobs is it meant for, and when should it stay out of the way?**

The docx skill (`skills/docx/SKILL.md`) is a set of instructions and scripts for Claude to use on Word files: creating, reading, editing and manipulating `.docx` documents and `.dotx` templates. Its description covers tables of contents, headings, page numbers and letterheads, inserting or replacing images, find-and-replace, tracked changes and comments. A request for a report, memo, letter or template delivered as a Word file also triggers it. The description rules out four things: PDFs, spreadsheets, Google Docs, and general coding tasks unrelated to document generation.